**Why reworded or longer RAG answers still passed**

An answer that paraphrased the reference, restructured it as a list, or added further explanation could still earn a true `<is_correct>` verdict, provided it kept the essential meaning, left out nothing critical and did not conflict with the reference. One answer about prompt chaining added points on traceability and debugging and still passed. That substance-over-wording standard is how Claude 3.5 Sonnet, acting as judge, graded Generated Answers against reference Correct Answers in the recorded end-to-end evaluation of the Claude Cookbook guide "Retrieval augmented generation", published July 2, 2024.